Yuki and her business partner both message their Discord bot to reach Claude Code while running an online tea shop. Nobody else needs access, yet outsiders could still trigger approval codes.

When Yuki runs `/discord:configure`, a skill in the Discord plugin from Anthropic's `claude-plugins-official` repository, Claude is directed to read out the allowlist and ask: "Is that everyone who should reach you through this bot?" If she says yes and the policy is still `pairing`, Claude offers, without waiting to be asked, to run:

```
/discord:access policy allowlist
```

The stated reason is that nobody else can then trigger pairing codes. Had the allowlist been empty because Yuki never paired herself, the skill would have Claude tell her: "DM your bot to capture your own ID first. Then we'll add anyone else and lock it down."